**Where a password manager integration change is recorded**

A change to an organization's password manager integration setting can be found by listing compliance activities with the Claude API call `GET /v1/compliance/activities`. It is reported within a `ClaudeOrganizationSettingsUpdated` activity, as one item of `updates`. The setting's state just before the change is `previous_value` and its state just after is `current_value`; these are booleans when set, but may be null or left out. Look for the item whose `type` equals `password_manager_integration_enabled`.